The quote-build skill in Claude for Manufacturing treats a quote as a controlled document that uses the plant's own template, captured by the plugin's `onboarding` skill, and never the house style. When that template is unavailable, quote-build uses a neutral quote structure that covers every required section. It also flags that the controlled template was unavailable.